**Does the rewriting script need fixing after a denial?**

Tomás, a data engineer, works with Claude Code in auto mode and has a small script that edits tool inputs before they run. One afternoon a call is refused with this message, and he opens the script expecting to rewrite it:

```text
a hook changed this call's input after auto mode reviewed it
```

He can usually close it again. The script is a `PreToolUse` hook, which runs before a tool call, and it returned `updatedInput` without a `permissionDecision`, so the server-side classifier review hadn't covered the changed input. After a denial with this text, Claude can issue the changed call again so that the server reviews it.

Tomás can leave the hook as it is unless Claude tells him in its reply that auto mode couldn't check the call. The text appears in interactive terminal and VS Code sessions on a direct connection to the Anthropic API.